**How to work through the legal-clinic supervisor review queue**

These steps are for a supervising professor using the supervisor-review-queue skill in the Claude for Law School Clinics plugin (`legal-clinic`), from Anthropic's claude-for-legal repository. The queue holds student work awaiting the professor's approval.

**1. Open the queue.** Run the skill with no arguments to see what is waiting, by urgency and by student:

```
/legal-clinic:supervisor-review-queue
```

If the clinic did not choose the formal review queue, the skill tells Claude to explain that the clinic is set up for flags or lighter-touch supervision, that no formal queue exists, and that switching means editing Supervision style in CLAUDE.md.

**2. Read the "What's waiting" view.** It opens with the number of pending items and the age of the oldest in hours. A deadline-sensitive table and a standard table follow, each with columns for ID, type, client, student, why flagged and waiting. A by-student breakdown comes last.

**3. Review an item.** This shows the full content, the reason it was flagged and the student's notes.

**4. Act.** The arguments are `--approve ID`, `--return ID 'note'` and `--edit ID`.

```
/legal-clinic:supervisor-review-queue --approve Q-003
```

Approving sets the status to approved and notifies the student.

```
/legal-clinic:supervisor-review-queue --return Q-004 "Check the service requirement — local rules changed"
```

Returning sends the item back with a note, and the student revises and resubmits. The third action, edit-then-approve, lets the professor edit inline. The edited version is the approved one, and the original is kept in the log so that the student sees the diff.